To adjust a setting on the proxy of a Claude Enterprise MCP tunnel, or to change a value passed to its Helm chart, an operator works within one area of the feature. Proxy settings and chart values both belong to MCP tunnel configuration. Forward proxy settings are grouped elsewhere despite the similar wording: they sit with hostnames and ports among the network requirements.